Write a tool's error text as if Claude had to act on it, because that text is the context Claude gets for recovering or adapting. On the Claude API, a useful message states what went wrong and what Claude should try next. `"Rate limit exceeded. Retry after 60 seconds."` does both: the first sentence names the problem and the second gives the action. Wording of this kind is called an instructive error message, and it belongs in the `content` of your `tool_result` block in place of a bare `"failed"`.